# Decision guide: which Claude Code control turns off what

Several Claude Code controls switch a capability off. Choose by the need.

**External tools open sessions through links, and your environment restricts protocol handlers.** Use `disableDeepLinkRegistration`. Deep links allow an outside tool to launch a Claude Code session with a pre-filled prompt, and they use the `claude-cli://` protocol handler. This key stops Claude Code from registering the handler with the operating system, which also suits environments where registration is managed separately.

```json
{
  "disableDeepLinkRegistration": "disable"
}
```

**You don't want the Artifact tool in one particular session.** Set the environment variable `CLAUDE_CODE_DISABLE_ARTIFACT` to `1`. The tool, which publishes session output as a private web page on claude.ai, is then off for that session.

**You want the Artifact tool off in your own settings.** Run `/config` and turn off the **Artifacts** row. Claude Code records the choice as `enableArtifact` in your user settings and clears any `disableArtifact` key, which is deprecated.

**Developers should use the desktop app on remote machines only.** Deploy `disableDesktopLocalSessions` as `true` through managed settings. It applies to the Claude desktop app from v1.37937.0 and has no effect on the terminal CLI. Two companion keys belong with it, each meeting a different need:

- `sshConfigs` supplies users with an SSH connection that works once on-device sessions are gone.
- `sshHostAllowlist` restricts the hosts that users may connect to.

Before deploying, check whether this would be the device's first admin source. In that case Claude Code can stop applying the policy that Claude Desktop supplies unless you let the embedding host add policy.